**`rotate`**

`rotate` tilts a message in the Claude Desktop app's Code tab. Its value is a number of degrees from `-3` to `3`. A Claude Code mod sets it in the `style` object of `$.theme.set`, on `UserMessage` (your messages) or `AssistantMessage` (each block of text in Claude's replies), and it needs Claude Code v2.1.329 or later. A JavaScript example:

```javascript
const style = { UserMessage: { rotate: 2 } }
```